Reviewing a pull request for a city parks department's trail-conditions bot, an engineer wonders whether the pod's settings are complete. The bot runs on EKS and signs in to Claude with a token file that Kubernetes places in the container.

This is the projected-token path of Workload Identity Federation for the Claude API, and the container sets five environment variables:

```yaml
env:
  - name: ANTHROPIC_IDENTITY_TOKEN_FILE
    value: /var/run/secrets/anthropic.com/token
  - name: ANTHROPIC_FEDERATION_RULE_ID
    value: fdrl_...
  - name: ANTHROPIC_ORGANIZATION_ID
    value: 00000000-0000-0000-0000-000000000000
  - name: ANTHROPIC_SERVICE_ACCOUNT_ID
    value: svac_...
  - name: ANTHROPIC_WORKSPACE_ID
    value: wrkspc_...
```

The first gives the path of the projected service-account token, which the Anthropic SDK reads before handling the exchange and refresh. The rest identify the federation rule (`fdrl_...`), the organization, the Anthropic service account (`svac_...`) and the workspace (`wrkspc_...`). `ANTHROPIC_WORKSPACE_ID` is required when the federation rule covers multiple workspaces, so the reviewer should check the rule if that variable is missing.